The Midnight Galaxy theme, part of the theme-factory skill in Anthropic's anthropics/skills repository, defines a palette of four colors. Each color has a name and a hex code. Deep Purple is `#2b1e3e`, Cosmic Blue is `#4a4e8f`, Lavender is `#a490c2`, and Silver is `#e6e6fa`. The theme file `skills/theme-factory/themes/midnight-galaxy.md` lists them in that order under its Color Palette heading.